Sandboxes are back after a database restore, and the manager of a restaurant supply marketplace asks when the ordering app can reconnect and whether yesterday's writes are gone for good.

Self-hosted Claude Managed Agents has a simple readiness test: start a session with an agent that isn't paused. If it can run a command, start the applications again. Next, ask the creators of any scheduled deployments that you paused to unpause those that they still want. Teams that use the Files API also list the files whose contents are gone, with this command, run as the documentation in the new archive shows:

```
cma-server files audit
```

As for yesterday's writes, the database whose name ends in `_upgraded` still holds what clients wrote after the backup. The marketplace drops it once it no longer needs that data.